A travel planner built on Claude Managed Agents (beta header `managed-agents-2026-04-01`) normally opens hotel and museum pages while drafting itineraries. One morning every attempt to open a page fails, whatever the site, although sessions go on running. The developer starts rewriting the agent's domain lists.

Before doing that, it is worth checking the Capabilities page of the Claude Console. That page holds the organization's web fetch settings, and they govern the `web_fetch` tool, which retrieves the content of a URL, in Managed Agents sessions as well. Once an administrator turns off web fetch, any `web_fetch` call comes back to the agent as an error result. Turning it off does not stop the session, which continues after the failed call.

If this is the cause, the remedy lies with the organization's setting, and edits to the agent's `allowed_domains` or `blocked_domains` will not restore fetching.